**An invite I sent for a Claude chat says "Pending." Does that mean the person has no Claude account?**

No, Pending means only that the person hasn't opened the invite yet. Claude never reveals to you whether an email address has an account, and every invite looks identical on your side until it is opened.

While it's pending, you can remove the invite from the share dialog whenever you like. If you leave it and the person doesn't open it, it expires after 30 days. Once they open it, the Pending label no longer applies.